**Q: What changes about a data model's audience once AI agents do the querying?**

The end user changes, says Anthropic's June 3, 2026 article "How Anthropic enables self-service data analytics with Claude". A data model used to be consumed by a data expert such as a data scientist. In agentic analytics it is consumed by agents acting on behalf of users whose data expertise, and whose understanding of the underlying infrastructure, varies. The authors treat this shift as a challenge: results can't require the user to validate their underlying correctness, because the end user doesn't know how.